**Q: I'm writing a Swift app and already use Apple's Foundation Models framework. Is there an official way to plug Claude into it?**

Yes. Claude for Foundation Models is a Swift package, currently in beta, that makes Claude available as a server-side language model inside Apple's Foundation Models framework. Its repository is at github.com/anthropics/ClaudeForFoundationModels. "Server-side" means that the model runs remotely and your app reaches it through the Claude API, unlike Apple's on-device model. The package is meant for apps on Apple platforms, and it targets the server-side language model API that Apple introduced in the OS 27 betas.